The month-end-prep skill in Anthropic's Small Business plugin covers two payment processor problems. If the processor is not connected, Claude asks for a settlement CSV from the processor's website, and it must include the fee column and not just the gross amount, or the net-to-net match in Step 3 can't be done. If a connected processor returns zero payouts for the period, Claude treats that as a data gap and not a clean zero. It says the connector returned nothing, asks for the same CSV, and names the gap in the report instead of reconciling against an empty set.